Two paths lead from one period of an always-on agent's work, called a run, to a later one. First, the run can set a timer, which wakes the agent again at a later point. Second, a user's reply to a message returns as an event in the event inbox, where events wait to start runs. These paths make the five primitives (event inbox, timers, memory, permissions and outbox) a cycle, according to "Building always-on agents," the Claude Platform guide by William Hu published November 13, 2026.